**Q: The first drafts of decks I get from Claude feel generic. What should I put in my request so the first version lands closer?**

Give Claude more context about the work. Two additions improve the first version of an artifact, whether it's a deck, a doc or another kind.

First, name the audience and the purpose: "This is for my leadership team, who will use it to set next quarter's budget."

Second, show an example. Attach a deck, doc or screenshot you like, and say what Claude should take from it: "Match the structure of this deck, not its colors." That instruction tells Claude which parts of the example to follow and which to leave behind.